**A mobile app that compresses receipts twice**

A phone app saves each receipt as a JPEG, then its backend re-encodes the file as lossy WebP to speed up calls to Claude Sonnet 5.6. Requests get lighter and latency can drop, but two rounds of encoding are the kind of repeated pass most likely to introduce artifacts that damage results. The team should open the final files, exactly as submitted to the Claude API, and judge whether they remain good enough for the task. This is the trade-off of lossy image compression in Claude vision.